A backend developer, Freya, wants to refuse calls according to a custom header, and she needs to know which headers her script will see and whether masked ones arrive blank.

In Claude Code's self-hosted Agent Proxy, that script is the request hook, an executable named `request` that reads the request on standard input. After the request line comes `Host`, followed by the headers the session sent. Two kinds are absent: `Proxy-Authorization`, and any header listed in `SELF_HOSTED_AGENT_PROXY_STRIP_HEADERS`. A rule can't depend on a stripped header.

The session's `Authorization` header comes with its real value, and so do headers that are redacted in the proxy's checks to Anthropic, so Freya must not let the hook log or store them. A repeated header comes as one line, holding the value that the proxy forwards.